A developer-tools marketplace hands Claude API access through to its subscribers, and Anthropic requires it to charge every model request to a customer. One subscriber's requests fail with `linked_billing_required`, although they send `anthropic-user-profile-id` and set `bill_to` to `user_profile`.

The marketplace uses Linked billing, a beta feature of Claude Platform OAuth, as an organization limited to billing customers. That limit adds a rule about user profiles, the records that represent customers in the marketplace's organization. Only a profile whose `access_type` is `passthrough` may be billed. Billing a profile of type `application` produces `linked_billing_required`, however correct the header and body are. The developer should check the `access_type` of the failing subscriber's profile and make sure every profile it bills is `passthrough`.